**Why would the dispatcher's requests start failing after an upgrade when `ANTHROPIC_BASE_URL` never changed? I'm reviewing risks before taking self-hosted Claude Managed Agents on Kubernetes past 0.16.0.**

Check whether that URL answers with a redirect. The dispatcher in the new release doesn't follow redirects, so when you upgrade from 0.16.0 or earlier, a base URL that merely forwards to your server can make requests fail. Set `ANTHROPIC_BASE_URL` to the server's final address.

Be careful how you change it. The dispatcher manages sandboxes and can delete sessions' files if the URL changes while it runs. Stop it first ("Stop running work" through step 3), read a session at the new address, and go on only when that request returns `200`.